Teams building a Claude chat agent under a cost constraint can trade about 1.6 seconds of median task time for a much lower price per task. In the eval of the Claude latency optimization cookbook (November 2, 2026), the fastest qualifying setting used Opus 5.5 with fast mode, finishing in 2.3s at p50 for $0.0557. The budget alternative took 3.9s, cost $0.0162, about a third as much by the cookbook's description, and answered 97.1% of tasks correctly. That alternative is Sonnet 5.5 at medium effort with prefetch. Timings depend on service conditions and may differ on another run.